**Code review: a Python settings module that hard-codes Claude Opus 5.5**

The pull request adds this module to a summarization service:

```python
MODEL_IDS = {
    "claude_api": "claude-opus-5-5",
    "bedrock": "anthropic.claude-opus-5-5",
    "bedrock_runtime": "global.anthropic.claude-opus-5-5",
}
CACHE_READ_SHARE_OF_INPUT = 0.10  # used for every model
```

**Comment on `MODEL_IDS`.** The three strings are correct for Claude Opus 5.5 on the Claude API, Amazon Bedrock, and Amazon Bedrock (bedrock-runtime). The PR description asks how these IDs relate to aliases and pinned snapshots. Claude Platform's "Model IDs and versioning" page explains how all three work, so please read it and link it in a comment: https://platform.claude.com/docs/en/about-claude/models/model-ids-and-versions.

**Comment on `CACHE_READ_SHARE_OF_INPUT`.** One constant can't serve every model, because the price of a prompt caching read differs by model. For Claude Opus 5.5 a cache read costs 5% of the base input price, which is $0.20 per million tokens against $4 for input. The 0.10 here would double our estimate. Make it a per-model table and fill it from the Pricing page, https://platform.claude.com/docs/en/about-claude/pricing, which carries the full price list with prompt caching rates and batch discounts.

**Comment on the choice of model.** Claude Opus 5.5 has the status Active (legacy). It remains available, Claude Opus 5.6 is the current Opus model, and retirement comes no sooner than September 22, 2027. Nothing in the module records that. Add a note pointing to "Model deprecations" at https://platform.claude.com/docs/en/about-claude/model-deprecations. That page gives lifecycle status and retirement commitments for every Claude model, so the same link covers whichever models we add to this dictionary later.

**Verdict:** changes requested on the cache constant. The two links can go in the same commit.